**Comparison: Two Routes to a 9:16 Video in Picsart Media Studio**

Picsart Media Studio is a Claude marketplace plugin that converts plain-language requests into editable scenes. It builds those scenes from the user's clips and photos, Picsart Drive files, text, and built-in templates, looks and transitions. Two example prompts on its listing ask for the same aspect ratio, 9:16, but they illustrate different uses.

| | Edit and Assemble Videos | Reframe Videos |
|---|---|---|
| Starting material | Three clips | One video |
| Requested action | Join the clips | Reframe the video |
| Target ratio | 9:16 | 9:16 |
| Added instruction | A transition on every cut | Follow the speaker instead of center-cropping |

In the assembly example, the ratio is a property of a video being put together from separate pieces, and the added instruction concerns the points where one clip meets the next. Transitions are among the plugin's built-in materials. The reframing example starts with a video that already exists, and its added instruction concerns how the new frame is chosen. The user asks for the speaker to be followed and rules out a center crop.

Alongside these uses, the listing names the plugin's tools, each prefixed with `picsart_media_`. Six of them use the verb "apply": `picsart_media_apply_effect`, `picsart_media_apply_gradient`, `picsart_media_apply_look`, `picsart_media_apply_motion_preset`, `picsart_media_apply_scene_template` and `picsart_media_apply_text_animation`. Two of those names contain "look" and "template," the same words used for the plugin's built-in looks and templates.